**How to run bump-plugin-shas and read the result**

To refresh external plugin pins nightly, add a workflow that calls the `bump-plugin-shas` composite action from `anthropics/claude-plugins-community`. Always pin the action to a commit SHA, never to `@main`.

```yaml
name: Bump Plugin SHAs
on:
  schedule:
    - cron: '23 7 * * *'
  workflow_dispatch:

permissions:
  contents: write
  pull-requests: write

jobs:
  bump:
    runs-on: ubuntu-latest
    steps:
      - uses: actions/checkout@v4
      - uses: anthropics/claude-plugins-community/.github/actions/bump-plugin-shas@<PINNED-SHA>
        with:
          marketplace-path: .claude-plugin/marketplace.json
          max-bumps: 20
```

After a run, the action exposes three outputs named `bumped`, `skipped` and `pr-url`. Start with `pr-url`. An empty value means there was nothing to bump. Otherwise it holds the URL of the bump pull request, and `bumped` and `skipped` give the per-plugin detail.

Do not wait for `on: pull_request` workflows on that pull request. Pull requests opened with the default `GITHUB_TOKEN` do not trigger them, because of GitHub's recursion guard. The action validates inline before opening the pull request, and the pull request body links back to the workflow run as the validation evidence.

Keep the scope of that evidence in mind when reviewing. `claude plugin validate` is the only command the action runs against each cloned plugin, which means the plugin's own code is never executed during the bump.